**What do I need in hand before my first Claude Managed Agents call?**

Two things for the request itself: credentials and a beta header. The credentials can be for the Claude API, or for a cloud platform that offers Managed Agents, namely Amazon Bedrock, Claude Platform on AWS, or Claude Models on Google Cloud (Anthropic managed). The beta header is needed because Managed Agents is in beta, and it goes on every request to a Managed Agents endpoint, not only the first one. Its value is `managed-agents-2026-04-01`, and the SDK and the `ant` CLI add it for you. One account condition also applies: to run cloud or self-hosted sandboxes, your organization must not have HIPAA readiness enabled.